Fatima is building an internal admin form for a media company, with a dropdown that lets team leads choose what to cap in their workspace. Her placeholder options, such as "rpm" and "daily", are labels she made up. The form will call the Claude API's Set Workspace Rate Limits endpoint, `POST /v1/organizations/workspaces/{workspace_id}/rate_limits/{rate_limit_id}`, where each item in the `limits` array names a limiter `type`. The endpoint accepts nine values:

- `fast_itpmca`
- `fast_otpm`
- `input_tokens_per_minute`
- `input_tokens_per_minute_cache_aware`
- `output_tokens_per_minute`
- `requests_per_minute`
- `tokens_per_day`
- `tokens_per_minute`
- `tool_uses_per_second`

Fatima maps each dropdown label to one of these strings and pairs it with a `value`, either an integer to set the workspace override or `null` to clear it:

```json
{"limits": [{"type": "tool_uses_per_second", "value": 10}]}
```